The release-notes step in a mobile app's build pipeline runs the `ant` CLI against Claude Models on Google Cloud (Anthropic managed), the Anthropic-run Claude API reached through a Google Cloud project. After a move to a new build image, the step stops with an error, although the Google Cloud settings are unchanged.

Stray Anthropic settings are worth checking. The CLI stops, for example, when only some of Anthropic's federation variables are set. Those are `ANTHROPIC_FEDERATION_RULE_ID`, `ANTHROPIC_ORGANIZATION_ID`, `ANTHROPIC_SERVICE_ACCOUNT_ID`, `ANTHROPIC_IDENTITY_TOKEN` and `ANTHROPIC_IDENTITY_TOKEN_FILE`. It also stops when the configuration profile named by `--profile` or `ANTHROPIC_PROFILE` doesn't exist.

The build log can help too: when more than one credential is set, `ant` prints a note naming the one it uses. For this offering, the developer should clear all federation variables, the profile, and any API key or authentication token.